An organization that uses customer-managed encryption keys might ask whether its key covers a tool call that Claude makes through an MCP tunnel in Claude Enterprise. The answer depends on the product where the call originates. Each MCP request, and the response to it, follows the key coverage of the Claude product that sends it.